Can you assume that an exported cloud conversation shows everything Claude saw, and that a human typed each `user` message? Neither assumption holds. Certain messages delivered to Claude are missing from the export, and the `user` role also covers messages that came from no person. Images and thinking blocks are dropped as well. What remains is the users' prompts, the assistant's replies, and the tool calls with their results. That content makes up the remote session transcript, which the Compliance API's messages endpoint returns to Claude Enterprise organizations.